Until December 14, 2026, the Claude API accepts a Messages API request that a sandbox script authenticates with a valid key from the company's second Claude organization, one that doesn't run the session. That acceptance is temporary for Claude Managed Agents (beta) cloud sandboxes with `limited` networking. Once the restriction applies, the same request fails with status 403 and the text `Access restricted by network policy. Contact IT Administrator.` The rule behind it is the set of Claude API restrictions in limited sandboxes, and moving the request out of the sandbox keeps it working.